Getting an installer onto a machine is not the end of the desktop step in an enterprise rollout. Does the virtual machine (VM) image download? Does the app start? Can the user sign in via SSO, the organization's single sign-on? An administrator should verify each of these three points once the Claude Desktop app has been deployed for Claude Cowork.